Three keys power a museum's audio-guide generator, yet the report of who used Claude names one person, one service account and one bare key ID. The developer wonders why the third looks different.

The kind of key decides it. In the beta Usage and Cost Analytics API, `actor` is the identity a request is attributed to. A personal key or a service account key acts as the user or service account it's linked to, so that identity fills `actor` while `api_key_id` carries the key's ID. A workspace key (legacy) has no linked identity. Its requests show the key itself as `actor`, and `api_key_id` holds the same key's ID.

For a Claude Console organization, where `api_key_id` applies, the Python SDK can show both side by side:

```python
client = anthropic.Anthropic()

rows = client.beta.organization.analytics.usage.list(
    starting_at="2026-09-01T00:00:00Z",
    ending_at="2026-09-08T00:00:00Z",
    group_by=["actor", "api_key_id"],
)
```